**Troubleshooting guide: size-related failures in MCP app widgets**

MCP app widgets are interactive UI elements that an MCP server renders inline in a chat, fed by the results of the server's tools. Host applications cap the length of tool-result text, and an oversized result can produce failures that do not look like size problems. The `build-mcp-app` skill in Anthropic's mcp-server-dev plugin includes a payload-budgeting reference that pairs three symptoms with their likely causes.

**The widget reports a JSON parse error on `content[0].text`.** The result probably went over the host's cap, and the host replaced the JSON with a file-pointer string.

**One query works, but a request for "all of X" breaks.** The number of rows multiplied by the number of columns has likely pushed the result past the cap.

**Everything works in MCP Inspector but fails in Claude Desktop.** Payload size is the probable cause here too, since Inspector places no cap on tool results and Desktop does.

All three point to one remedy: the server enforces its own ceiling of about 130KB and gives up data in a fixed order.

1. Full rows go out whenever `JSON.stringify(rows).length` is under the ceiling.
2. When it is not, columns are pruned down to those that the rendering spec, the description of how the widget draws the data, actually references.
3. Rows are truncated only as a last resort.